**Q: One of our Slack channels was set up for Claude Tag before we used Terraform. If I add it to Terraform with only a couple of settings, the rest stay as they are, and the plan would warn me otherwise, right?**

No, on both counts. When a channel is already set up, the `anthropic_beta_claude_tag_slack_channel` resource of the Anthropic Terraform provider takes it over. The first apply then clears each of these stored values that your `settings` argument leaves out:

- `enabled`
- `instructions`
- `model`
- `environment_id`
- `guest_policy`

The plan does not list these removals, so reading it will not reveal them. Once cleared, a setting is inherited rather than stored on the channel, and its old value cannot be restored. Any value that you want to keep has to be written into `settings` before that first apply.